`FIC-101`, `TT-205` and `LAH-301` are names in the ISA-5.1 instrument identification style, one of the industrial ISA conventions. ISA-95 and ISA-88 supply another convention, an equipment hierarchy. Reading existing Timebase Historian tag names and writing new ones under these conventions is the purpose of a skill in the Timebase Historian plugin, listed in the Claude marketplace, and that skill is called `tag-naming`.